**The Zoom Accounts API inventory in the Zoom plugin**

The Zoom plugin is a partner-built Claude plugin for planning, building and debugging Zoom integrations, kept in Anthropic's GitHub repository anthropics/knowledge-work-plugins. Its rest-api skill contains a file named `references/accounts.md`, which describes itself as the authoritative endpoint inventory for the Zoom Accounts API. An endpoint inventory is a list of the HTTP methods and paths that an API offers, each with a summary and an operation ID.

The file mirrors the official Zoom API Hub OpenAPI document for the Accounts product area, and its methods and paths are generated from the API Hub `paths` object. It gives the location of the canonical OpenAPI JSON as https://developers.zoom.us/api-hub/accounts/methods/endpoints.json and the base URL of the API as `https://api.zoom.us/v2`.

The inventory counts 59 endpoint operations, 46 path templates and 6 tags. Operations outnumber templates because one path can accept several methods. A tag is a named group of operations, and the six groups are uneven in size:

| Tag | Operations |
|---|---|
| Accounts | 11 |
| Dashboards | 26 |
| Data Requests | 5 |
| Information Barriers | 5 |
| Roles | 8 |
| Survey Management | 4 |

The file also states how it divides work with the rest of the skill. It is meant for endpoint discovery and inventory. The skill's `examples/` folder is there for orchestration patterns, and the file says that folder should not be treated as the canonical source of path names.